"[name] is [role] on this account, not an owner" is the label an advisor should see when an account turned up only because a person with authority over it, and no ownership, matched the search. That account goes in a separate place in the list and must never appear as one of the household's own. The instruction applies where the system, a custodian for example, gives each person's role. Claude receives it from `account-only-systems.md` in Anthropic's Claude for Financial Advisors plugin.